Several moments in a Python Agent SDK (`claude-agent-sdk`) run that are not tool calls have a hook event of their own. The submission of a prompt maps to `UserPromptSubmit`. Just before messages are compacted, the event is `PreCompact`. A subagent's start and stop correspond to `SubagentStart` and `SubagentStop`, stopping execution corresponds to `Stop`, and notification events go to `Notification`.

```python
subagent_events: list[HookEvent] = ["SubagentStart", "SubagentStop"]
```